A business development manager is tired of rerunning the same search every Monday to see whether anything new fits his criteria. He would rather have fresh results arrive where his team already talks, and he also wants to check what people are posting publicly about his industry.

The Crustdata plugin for Claude lets him set up watches, which send new matches to a webhook, Slack or Google Chat. If his team uses Slack or Google Chat, he can pick that as the destination, and a webhook is the third option. Beyond watches, Crustdata can search social posts, search the web and read web pages, so the same plugin covers his reading of industry posts and the pages he wants to look through.